Daniel, a cloud administrator, is asked to host a fleet of Agent SDK agents. The developers have already isolated each agent, but he can see that an agent could still open connections to anywhere on the internet.

Cloud-native network controls close that path, and they combine with any of the isolation technologies used for Claude Code and the Agent SDK: sandbox runtime, containers, gVisor or VMs. Daniel starts by running the agent containers in a private subnet with no internet gateway. He then configures cloud firewall rules, such as AWS Security Groups or the GCP VPC firewall, to block all egress (outbound traffic) except to his proxy.

With both controls in place, outbound requests from an agent can go only to the proxy, which enforces domain allowlists and forwards requests to external APIs.